Plain HTTP on port 8400 is what the self-hosted Claude Managed Agents server speaks, and the server API key travels with requests from your applications. Clients outside the Kubernetes cluster should therefore not connect until TLS is handled in front of it. The component doing that job has to leave paths and headers intact, avoid buffering or caching responses, and not repeat any `POST` a server has accepted. It is a load balancer or ingress that terminates TLS ahead of the `cma-server` Service.